An equity research associate updates a company's revenue figure in a sector presentation and then notices a growth percentage on the same slide. It was calculated from the old revenue. Should an automated update recompute it or leave it?

The deck-refresh skill in the pitch-agent plugin, from Anthropic's anthropics/financial-services repository, leaves that decision to the associate. Figures computed from other figures, such as growth rates and share percentages, are what the skill calls derived numbers. It notes that most decks have something like "+15% YoY" baked in that goes stale once revenue moves.

So in Phase 1, while gathering the new data, Claude is told to ask whether derived numbers should be recalculated or left alone. The skill treats this as a judgment call the user should make, not Claude. If the associate doesn't ask for recalculation, Claude doesn't recalculate.